Writing your own failure message for Claude in Go means returning it as content with a `nil` error from inside the tool's handler function. The alternative, returning the error, leaves the wording out of your hands afterward: it becomes a tool result marked `is_error: true` internally, and there is currently no supported way to intercept it before it is sent. This is how the beta tool runner in the Claude API's Go SDK treats handler errors.

```go
if err != nil {
	return anthropic.BetaToolResultBlockParamContentUnion{
		OfText: &anthropic.BetaTextBlockParam{
			Text: "The search service did not respond.",
		},
	}, nil
}
```